Jonas handles release builds for a small studio. The team has just added a video-calling library to their Mac app, and on a coworker's older laptop the app will not load it. He needs a short list of build settings to inspect.

The library is the Zoom Video SDK. The Zoom plugin in Anthropic's knowledge-work-plugins repository ships a macOS troubleshooting guide for it, with an entry titled "Framework/load issues". According to the guide, there are two things to examine:

- "Validate embed/sign settings in Xcode target."
- "Check architecture and minimum macOS version compatibility."

Jonas opens the app's target in Xcode and validates how the framework is set to be embedded and signed. He then notes the laptop's architecture and macOS version and checks them for compatibility with the build's architecture and minimum macOS version.